One "Remove" link per row is what the designer drew for the job table in a wedding-planning tool. Rows list memory reorganizations, some still working and some long finished.

Each row is a Claude Managed Agents dream (research preview on the Claude API), an asynchronous job that rebuilds an agent's memory store, and no single operation fits every row. Cancel acts on a `pending` or `running` dream and returns 400 on a `completed` or `failed` one. Archive acts on a `completed`, `failed` or `canceled` dream and returns 400 on a `pending` or `running` one. With the Python SDK, the link can branch on fresh status:

```python
dream = client.beta.dreams.retrieve(dream.id)
if dream.status in ("pending", "running"):
    client.beta.dreams.cancel(dream.id)
client.beta.dreams.archive(dream.id)
```

An active dream is canceled first and then archived, while a finished one goes straight to archive. Archiving cannot be undone.